Portfolio management and deals, a front-office seat in Anthropic's guide "The AI investment firm", is divided between Claude and the people on the team. Under the guide's operating model, Claude takes on the morning brief, what-ifs and diligence checks. The team keeps judgment, the market view and the choice of which deals to do.